**No online videos in artifacts, no spellcheck underlines on Linux**

In a third-party (3P) Claude Desktop deployment, a user may notice artifacts that render on the device but lack online videos, or no spellcheck underlines on Linux. In the Code tab, the only route for previewing an Excel file may be Claude's workspace (the local VM). Windows behaves differently on spelling and continues to fetch a dictionary for any language it has no native checking for. All of this matches the app's behavior with the managed-configuration key `disableNonessentialServices` turned on.